A technical lead at a small logistics software company keeps a list of Claude API features that her team is waiting on. One entry is a way to learn why a cached prompt was not reused, and she had held off adopting it while it carried a beta label. Before planning the next sprint, she wants to know whether that label still applies.

It does not. Anthropic announced that cache diagnostics is out of beta on the Claude API. The feature shows why a prompt cache missed by comparing consecutive requests and finding where the prompt prefix, the opening portion of the prompt, diverged. Her team turns it on by including the `diagnostics` object on a Messages request and sending it on every turn, with `previous_message_id` set to `null` on the first.